How far can two identical setups differ in seconds and in quality? When optimizing the latency of a Claude workload on an eval, the answer comes from running the current setup against itself: two side-by-side runs, the same tasks, and no candidate change included. The difference between them is taken as the noise, and it supplies the numbers that the decision rules need. This step is called the baseline run, and a measured latency search, which weighs many changes on that eval, starts with it.